Lucía builds a research assistant on Managed Agents and wants to try giving it memory, working from her terminal. She also feeds local files into her commands and would like each file's name and type to travel along with its contents. Her install dates from mid-April 2026.

Both needs point to version 1.3.0 of the `ant` CLI, Anthropic's command-line tool, released on 2026-04-23. That release added API support for the Managed Agents (CMA) Memory public beta, so the feature carried beta status when the support arrived. The same release began sending the filename and the content type when the CLI reads input from files. Lucía's build, if it is 1.2.0 (2026-04-16) or earlier, has neither change. Updating to `ant` CLI 1.3.0 or later gives her both.